# Incident review: a dashboard loses its Claude Tag channel

**Context.** An internal dashboard read one Slack channel's stored settings through the Claude Tag API, a beta for Claude Enterprise organizations only, using the Python SDK:

```python
client = anthropic.Anthropic()

channel = client.beta.organization.claude_tag.slack_channels.retrieve(
    "slch_011CZkZmRt4vNq8sHbYw2KdX"
)

print(channel.settings.enabled)
```

**What happened.** The call began returning `404`, although nobody had removed the channel.

**Cause.** A `slch_` channel ID or `slws_` workspace ID changes through just two events, after which the old ID gives `404`. One is removal followed by a new setup. The other is replacement: someone sets a channel up again in claude.ai while read-only mode is off, which can replace its record. An administrator had done the second.

**Why this channel qualified.** Replacement is possible only when both conditions hold:

1. The channel was set up with no settings. This one was set up when a teammate added Claude in Slack; Claude's first use or a request with no settings would count the same way.
2. Nobody has stored a setting on it or attached a Claude Tag Bundle since.

The team had seen a reply mode in earlier reads and assumed the second condition failed. That reply mode was chosen by a person in Slack, and such a choice doesn't count as stored even when a read returns it. The model that a code channel starts with doesn't count either.

**Follow-up.** The dashboard now keys its records by Slack's own workspace and channel IDs. On a `404`, it calls List Slack Channels with `slack_workspace_id` and `slack_channel_id` to find the current `slch_` ID.